**`kubectl edit` for an object that survives Argo CD cleanup**

`kubectl edit` is one way to remove the `argocd.argoproj.io/hook-finalizer` finalizer from an object that stays after you delete the leftovers of a failed setup sync. This arises with Claude Enterprise MCP tunnels deployed through Argo CD, after the setup error has been corrected. Once the leftover objects are gone, start a new sync. Should it fail immediately and repeat the first sync's message, run the sync once more.